**Q: When people finally solve the structure of a de novo binder complex, how close does it come to the design model? I'd like a yardstick for my RMSD values.**

About 1–2 Å, according to the thresholds reference of Anthropic's binder-gauntlet skill. Comparing experiment with design model, Gainza et al. (Nature 2023) reported 0.8 and 2.0 Å backbone RMSD for two binder co-crystals, Pacesa et al. (2025) reported 1.7 Å for the BindCraft BBF-14 complex, and Cao et al. (Nature 2022) reported 0.6–2.5 Å across five solved complexes. Comparing predictor with experiment, AlphaFold2 with a target template plus initial guess reproduced 5 of 5 previously solved minibinder complexes to about 1–2 Å (Bennett 2023).